A procurement coordinator at a mid-sized software company is reviewing subscription options and wants to know whether the engineers could try the feature that lets Claude Code split a huge job among many helpers at once. She needs a date, a maturity label and a list of eligible plans for her notes.

The feature is called dynamic workflows, and Anthropic announced it for Claude Code in the Claude changelog on May 28, 2026. The entry carried the label Beta and described dynamic workflows as available in a research preview on three plans: Max, Team, and Enterprise. Her notes can therefore say that, as of that announcement, engineers on any of those three plans had access, and that the feature was offered as a research preview.